**The `subscriptions/listen` RPC**

`subscriptions/listen` is an RPC introduced by SEP-2575, a Final Model Context Protocol (MCP) proposal created 2025-06-18 under the title "Make MCP Stateless". A client calls it to open a long-lived channel for receiving notifications outside the context of a specific request. It replaces the previous HTTP GET endpoint and ensures consistent behavior between the HTTP and STDIO transports. SEP-2575 captures the design as accepted, and the current MCP specification carries the authoritative requirements.